**Why a plugin's worktree hook gets skipped at launch**

If a plugin provides a hook for worktree creation and Claude Code starts without running it, check the version and the startup flags. Before v2.1.300, passing `--worktree` by itself was enough for the plugin's hook to be skipped. The other cause is load order: when `--tmux` accompanies `--worktree`, the worktree already exists by the time plugins load. To have the hook run under that flag combination, move the WorktreeCreate hook out of the plugin and into a settings file.